The Early Reachability Audit in the Claude Security plugin tells Claude to pause and ask the user about certain ordering divergences. The condition has two parts: the implemented message ordering diverges from the written definition in a way that looks deliberate, and the intent classification (whether early reachability was intended) hinges on evidence the code does not show. The audit notes that compatibility with non-conforming peers is a common reason for this kind of divergence.